Automatic prompt caching on the Claude Messages API, enabled by a top-level `cache_control` field, advances the cache breakpoint to the last cacheable block of every request. Request 1, holding the system prompt through the second user turn, writes everything to cache. Request 2 reads System through User(2) from cache and writes Asst(2) and User(3). Request 3 reads System through User(3) and writes Asst(3) and User(4). No `cache_control` markers have to be updated along the way.